An immunologist sees another model announcement with a chart of high scores and cannot tell whether any of it affects his flow cytometry analysis. AI Fluency for Scientists, a beta course on Claude Academy, addresses this in its last section, Set benchmarks for the progress that matters to you. New models come out often, and their public scores say little about a scientist's own work. The section teaches a repeatable way to measure whether AI is getting better at the tasks he cares about, and has him decide in advance what he will do when it is. He finishes with his own five-task benchmark, so that when a new model comes out he can tell in minutes whether it is better at his work.